**The Claude Platform Pricing page and per-token rates**

Pricing, a page in the Claude Platform documentation, gives the current per-token price of every Claude model. Its address is platform.claude.com/docs/en/about-claude/pricing. The token is the unit in which Claude models are priced, and rates are specific to each model. The price of a cache read, which is a read from the prompt cache, differs by model, so no single figure holds for all of them. These rates are one input to a model comparison, which Anthropic recommends making on cost per completed task.